**Securing source code as one loop: Anthropic's approach with Claude**

Anthropic's cybersecurity solutions page describes source-code security as a single continuous process. In Anthropic's account, Claude secures source code end to end by running five stages on a codebase as one loop:

1. Threat modeling derives a map of risks from the codebase and its past vulnerabilities.
2. Discovery reads the code to find flaws.
3. Verification checks that each finding holds up.
4. Triage ranks the findings so that real issues come first.
5. Patching writes the fix.

What joins the stages is shared context. Claude carries what it has learned across every stage, so a finding reaches the fix with its full history attached.

Anthropic's reason for this design is speed. The company argues that offensive capability is accelerating and that the find-and-fix loop, meaning the cycle from spotting a vulnerability to repairing it, has to close faster in response.

The model Anthropic puts forward for cyber defense is Claude Opus. Anthropic credits Opus with three qualities: it reads code carefully, it understands real risks, and it sustains the long workflows that continuous defense requires. Opus-powered cyber defense is also offered through Anthropic's partners. Alongside these claims, Anthropic reports that Claude Opus found 500+ high-severity vulnerabilities that had survived decades of scrutiny and automated analysis. That figure is attached to the name Claude Opus without a version number.